**Need just the first 50 message batches, however many pages that spans. Java SDK, sync client. Shortest code?**

Call `autoPager()` on the first page and treat it as a Stream. The Anthropic Java SDK then hands you items one by one across all pages and fetches further pages as needed:

```java
import com.anthropic.models.messages.batches.BatchListPage;
import com.anthropic.models.messages.batches.MessageBatch;

BatchListPage page = client.messages().batches().list();

page.autoPager()
    .stream()
    .limit(50)
    .forEach(batch -> IO.println(batch));
```

To go through every batch, the same pager works as an Iterable:

```java
for (MessageBatch batch : page.autoPager()) {
    IO.println(batch);
}
```

`IO.println` comes from JDK 25 style examples; on earlier versions, use `System.out.println`.